**Checking which workspaces a service account can reach**

To confirm where an automation identity has access in a Claude Console organization, list its workspace memberships and read the workspace ID, the role and whether the membership is implicit or explicit. Don't treat a missing entry as a failed grant right away, because very recent grants can lag before they appear. In the `anthropic` Python SDK (1.1.0+), using an `org:admin` OAuth token because Admin API keys are rejected here, the call is `service_accounts.workspaces.list` under `client.beta.organization`.

```python
memberships = client.beta.organization.service_accounts.workspaces.list(service_account.id)
explicit = [(m.workspace_id, m.workspace_role) for m in memberships if not m.implicit]
```